**Checking a Slack channel's connections before asking for work**

Before asking Claude Tag to fix a bug, an engineer should know whether the Slack channel has the connections the job depends on, for example a code connection like GitHub. Adding a connection that the channel lacks is something an admin can do. To find out what is already in place, ask Claude directly in that channel with the message `@Claude what can you access from this channel?`